Policy-redraft, a regulatory-legal plugin skill in anthropics/claude-for-legal, requires Claude to confirm the policy version before drafting. Given a file path, Claude reads it, asks "Is this the approved version of the policy, and is it the latest? A redraft against an outdated policy creates divergence." and records the answer in the reviewer note. Pasted text is trusted but flagged in that note as assumed to be the current approved version. With neither, Claude asks for one and does not guess the policy text from the gap tracker or web search.